Tagging finance mail in the Claude Agent SDK email-agent demo (anthropics/claude-agent-sdk-demos) can be done with keywords or with AI, and only the keyword route is described as what currently runs. That route calls `checkKeywords(email)` and, on a match, `context.addLabel(email.messageId, "Finance")`. The alternative hands the question to a Claude subagent through `context.callAgent()`, a version intended for when `callAgent` is implemented. Both appear in one TypeScript listener, the Finance Email Labeler.